**Shortening a one-block text message in the Claude API**

When a message to the Claude API consists of one text block and nothing else, the array syntax can be dropped. The long version wraps the text in a content block, which is an object labeled with a `type`:

```json
{"role": "user", "content": [{"type": "text", "text": "Hello, Claude"}]}
```

Writing the text as a plain string means the same thing:

```json
{"role": "user", "content": "Hello, Claude"}
```

Both versions are valid because an input message's `content` field takes either a string or an array of typed blocks.